**Claude Opus 4.1: send Bedrock requests without the ID**

Claude Opus 4.1 is the exception among models on Amazon Bedrock, where every other model accepts a user profile ID to attribute a request to an end customer. Including the ID in a Claude Opus 4.1 request can produce a `400` failure, so drop `user_profile_id` for this model. The cost of dropping it is that the request isn't attributed to any end customer.